**Are there cases where a dead Claude Code share link simply can't be brought back?**

Yes. You can't restore the link to a shared Claude Code session in these cases:

* The session was deleted.
* The session became one that can't be shared, meaning it may hold content that recipients shouldn't see.
* The link was **Public**, and you then moved your personal account into an existing organization.
* Anthropic turned the link off, for example after an abuse or copyright review.

These differ from fixable causes. A link blocked because an organization's **Share cloud sessions** setting is off calls for an Owner to turn it back on, and a **Public** link broken by a move to the Free plan opens again after upgrading to Max, Ultra, or Pro.